To keep the Anthropic Python SDK's default timeouts and connection limits while supplying your own HTTP client, avoid constructing `httpx2.Client` or `httpx2.AsyncClient` directly. Those are the raw classes of `httpx2`, the library that carries the SDK's requests to the Claude API. The classes that ensure the default configuration is retained are `DefaultHttpxClient` for sync use and `DefaultAsyncHttpxClient` for async use, and one of them should be the value of the `http_client` argument.